**httpx-aiohttp in the Anthropic SDK for Python**

httpx-aiohttp is a third-party library that the Anthropic SDK for Python (GitHub repository anthropics/anthropic-sdk-python) carries as a vendored copy, meaning that its source files sit inside the SDK's own tree. The copy lives in this directory:

```
src/anthropic/_vendor/httpx_aiohttp/
```

Its role is to provide the aiohttp-backed transport behind the SDK's `DefaultAioHttpClient`. The SDK itself gives Python applications access to the Claude API.